# Auto-connect in Claude Code Remote Control

Remote Control lets a browser at claude.ai/code, or the Claude app for iOS and Android, act as a window into a Claude Code session running on your computer. It is available on Pro, Max, Ultra, Team, and Enterprise plans, not with API keys, and on Team and Enterprise an Owner has to turn it on first. Auto-connect means that every interactive session joins Remote Control when it starts.

The control is an option in `/config` named **Enable Remote Control for all sessions**. It accepts three values. With `on`, an interactive session connects automatically at startup. With `off`, auto-connect is turned off in your user settings. With `default`, your own choice is cleared: Claude Code follows your organization's admin default when one exists and its own default otherwise. Should the default that applies to you be on, Claude Code asks you in a terminal session before enabling auto-connect.

The VS Code extension offers an option of the same name in the Settings section of its command menu, and the Desktop app has an auto-connect setting too.

A settings key is the alternative to `/config`. Placed in your user settings file, `~/.claude/settings.json`, it looks like this:

```json
{
  "remoteControlAtStartup": true
}
```

For terminal sessions, the effect of this key depends on where it is set. In user settings, auto-connect turns on unless a higher-precedence source sets `false`.

Auto-connect authenticates with your own claude.ai account. A session it starts shows up only in the Claude apps of that account, and nobody else gains access to it.